On a bakery's ordering tablet, the "Send" button is greyed out while Claude suggests a cake inscription, and it should light up again when the reply ends. The developer guessed at a method name and typed `streamEvent.TryPickMessageStop` inside the streaming loop.

That guess is wrong. In the Claude API C# SDK, `RawMessageStreamEvent`, the type of each item read from a `client.Messages.CreateStreaming` stream, has no `TryPickMessageStop` method. The correct name is `TryPickStop`, because the TryPick names drop the `Message`/`Raw` prefix.

```csharp
var aggregator = new MessageContentAggregator();
await foreach (RawMessageStreamEvent streamEvent in client.Messages.CreateStreaming(parameters).CollectAsync(aggregator))
{
    if (streamEvent.TryPickStop(out var stop))
    {
        // enable the Send button
    }
}
```

`parameters` stands for the `MessageCreateParams` request. The same naming gives `TryPickStart` and `TryPickDelta`. `TryPickContentBlockStop` is a separate method with a similar name, and it is not the replacement for `TryPickMessageStop`.